A mobile developer's app misses the first lines of an agent's reply, and after a dropped train connection it either loses events or shows them twice.

Claude Managed Agents streams events over SSE (server-sent events) and lists past events at a separate path:

```
/v1/sessions/:id/events/stream?beta=true
/v1/sessions/:id/events
```

The missing first lines come from ordering. Only events that occur after the stream opens are delivered, so she must open the stream before sending any events.

For dropped connections there is a three-step reconnect pattern. She opens the stream first, then lists history at `/v1/sessions/:id/events` to seed a set of seen IDs, then tails the live stream while skipping any ID already seen. The history list can be narrowed with `types[]=` if she needs only some event types.